A support engineer, Kofi, has an agent that investigates customer bug reports. He pastes ticket data into each prompt by hand, and every morning he re-explains yesterday's findings because the investigation starts from nothing. Sometimes he wants to try a second theory from the same starting point.

The Claude Agent SDK, for Python and TypeScript, offers two capabilities that replace these habits. The first is MCP, the Model Context Protocol, through which the SDK connects external tools and data sources to an agent. That is the way to link an outside source such as ticket data. The second is sessions, which maintain context across exchanges. A session can be resumed later, which suits Kofi's morning pickup, and it can be forked later, which suits branching off to test his second theory.